Reviewing a junior colleague's code for an internal IT help-desk bot, Darnell noticed something odd. The program carefully saved every employee question and every Claude reply in a list, yet the bot still lost the thread after one exchange. Looking closer, he saw that each call to the Anthropic API passed along only the newest question.

The colleague had done half the job. Keeping conversation context with the Anthropic API takes two things:

- Manually maintain a list of all messages in your code.
- Send the complete message history with every request.

Both are needed because neither the API nor Claude stores messages. A list that stays inside the program is invisible to Claude, and without a list there is nothing to resend. Darnell's review comment asked for the full saved list to go out on each call.